**Which EKS token should reach Anthropic?**

An EKS pod may already hold the token that IAM roles for service accounts (IRSA) injects, whose audience is `sts.amazonaws.com`. Don't reuse it for Workload Identity Federation with the Claude API. Project a separate service-account token with the audience `https://api.anthropic.com`. Then have the federation rule check both that audience and the Kubernetes `sub` claim, here the `inference-worker` service account in the `inference` namespace. Both checks go in the rule's `match` object:

```json
"match": {
  "subject_prefix": "system:serviceaccount:inference:inference-worker",
  "audience": "https://api.anthropic.com"
}
```